**Design Note: Visuals and Tools Built Inside Claude**

Claude can produce more than written replies. Two learning tasks on Claude Academy rely on visuals that appear in the conversation itself, and a related tutorial covers building tools to share. Each addresses a different person.

*The learner.* In "Apply a formula as you learn it," Claude builds a scatter plot directly in the conversation and leaves it blank. The learner supplies the points, drags them around, and observes how the fit responds. The task is meant for a particular stage of understanding: the person is already able to carry out the calculation but has no feel for it yet.

*The teacher.* In "Bring your whiteboard lesson to life," a person works out how to teach a concept while Claude sketches alongside. The visual streams in as part of the back-and-forth of the exchange. Its role has an order: it is a thinking tool for preparing the lesson first, and it becomes a teaching tool only if the teacher takes it further.

*The builder.* Custom artifacts let people build tools in Claude and share them. Claude Academy teaches this in a 9-minute tutorial, "Build and share tools in Claude with custom artifacts."

The contrast between the first two lies in who acts on the visual. With the scatter plot, Claude provides an empty space and the learner does the placing and moving. With the whiteboard lesson, Claude does the sketching while the teacher thinks through the explanation.